**Q: My users often pause 20 or 30 minutes between questions about the same document. I thought Claude's cache was stuck at five minutes. Any way around that?**

Five minutes is the default, not the only choice. Prompt caching in the Claude API lets you optionally extend the cache lifetime to 1 hour, which would cover pauses of that length. The trade-off is cost: the 1-hour lifetime carries a higher cache-write price, meaning you pay more when content is stored in the cache. When requests arrive closer together, the default may be enough, because each reuse of cached content refreshes the 5-minute timer at no extra cost. Compare the typical gap between your requests with those two lifetimes before choosing.